Who counts as the customer? A developer of salon-management software is sizing a table of identities for Claude requests. Her company sells to salons, and she isn't sure whether the rules about whom she may serve refer to her company or to the salons.

In the requirements for Enterprise Frontier Safeguards (EFS), "end customers" are your own customers, the ones to whom you offer EFS. For this product, the salons are the end customers, so she counts salons.

The next thing to settle is whether each offering is promptable or non-promptable, because most of the requirements depend on it. That classification sets which end customers can be served with EFS and how many user profiles are needed. The organization rule applies to both kinds: end customers are served separately from your internal use.